**The client's role in MCP URL mode elicitation**

URL mode elicitation, where a Model Context Protocol (MCP) server asks the user to open an external URL, leaves the MCP client's bearer token unchanged. Specification version 2026-07-28 describes the client's only responsibility as providing the user with context about the elicitation URL that the server wants opened. In practice the client MUST clearly display the target domain or host and gather the user's consent before navigating there.